**`details.content` and `details.model` can be `null` (Safety Cases API)**

In the response to a message read, meaning a request to read a flagged message, `details.content` is `null` whenever Anthropic can't return the message's text. The `details.model` field can be `null` in that response too, so don't count on it being filled in. To investigate such a message, turn to your own logs, the ones in which you log message IDs.